**Q: For some requests I want to drop one MCP server. Is deleting just its toolset from `tools` enough? Claude Messages API.**

No, remove both halves. The MCP connector (beta) enforces the pairing of servers and toolsets from each side. An MCPToolset is the `"type": "mcp_toolset"` object in `tools` that configures one server's tools.

If you delete only the toolset, a server remains in `mcp_servers` with nothing referencing it. That breaks the rule that every defined server is referenced by exactly one MCPToolset. If you delete only the server entry, the toolset's `mcp_server_name` points at a server that isn't defined, which breaks the rule that the named server must exist in `mcp_servers`. "Exactly one" also rules out two toolsets sharing a server, so add and remove each server together with its single toolset.